**Model name alone, or model name plus usage, in a Claude Code status line**

Seeing only the bracketed model name means that the script had no rate limit data, which reaches claude.ai Pro, Max, and Ultra subscribers or users behind a Claude apps gateway with spend limits after the first API response. When data exists, a `|` follows the name, then any of `5h:`, `7d:` and `spend:` that could be filled in. This is how the example rate limit status line for Claude Code behaves. Its Node.js version collects segments in `parts` and ends with:

```javascript
console.log(parts.length ? `[${model}] | ${parts.join(' ')}` : `[${model}]`);
```